Blaming a deploy because it came just before an incident only works if the timing is right. A one-hour timezone mismatch among chat, alert, dashboard and deploy tool can create such a sequence out of nothing. A marker reading "Deployed at 14:08" can also mislead, since it may show only the start of rollout, with the final pod switching as late as 14:20; the share of traffic served by each version over time is the better reference. These timing checks belong to the investigation checklist of `incident-investigate`, a skill in Anthropic's claude-tag-oncall plugin.